Before launching a meeting scheduler, a developer wants proof that Claude asks for several lookups at once. Timing requests with a stopwatch has told her little.

Counting `tool_use` blocks, the tool requests in a response, gives a direct test of parallel tool use in the Claude API. The prompt should need several independent calls. With the Python SDK, and `tools` holding her `get_weather` and `get_time` definitions:

```python
client = Anthropic()
messages = [
    {
        "role": "user",
        "content": "What's the weather in SF and NYC, and what time is it there?",
    }
]
response = client.messages.create(
    model="claude-opus-5-6", max_tokens=1024, messages=messages, tools=tools
)
tool_uses = [block for block in response.content if block.type == "tool_use"]
if len(tool_uses) > 1:
    print("✓ Parallel tool calls detected!")
```

A count above one means `claude-opus-5-6` made parallel calls in that response. The script needs `ANTHROPIC_API_KEY` set in the environment.